**Mythos user here. Could someone map out which cloud has keep-tail compaction for which Mythos version?**

Coverage of keep-tail compaction (the `compact-2026-09-04` beta that summarizes old turns and resends recent ones verbatim) varies by platform for Claude Mythos:

- **Amazon Bedrock:** Mythos 5.1 and Mythos 5.
- **Amazon Bedrock (bedrock-runtime, via InvokeModel):** Mythos 5.2 and Mythos 5.1.
- **Google Cloud (Google managed):** Mythos 5.2, 5.1 and 5.
- **Microsoft Foundry (hosted on Anthropic):** Mythos 5.2, 5.1 and 5.
- **Claude Platform on AWS:** none.
- **Microsoft Foundry (hosted on Azure):** none.

Mythos 5.1 is the one version that appears on all four cloud listings that include Mythos. The Claude API lists Mythos 5.2, 5.1 and 5, plus Claude Mythos Preview.